In code review for a grant-writing assistant, someone notices that the helper fetching a nonprofit's Claude credential returns `None` when the row is missing, and the value flows straight into the client constructor. The author expected a missing credential to cause an authentication error further down.

That error isn't guaranteed. The product uses Linked billing in Claude Platform OAuth (a Beta Service), where each linked customer's OAuth access token bills that customer. Handed a null token, the Anthropic SDK might fall back to the developer's own credential, and the developer would be billed for the nonprofit's request. The check has to come before the client is built. In Python, where `find_token` is the app's own lookup function:

```python
customer_access_token = find_token(customer_id)
if not customer_access_token:
    raise RuntimeError("No access token for this customer")

client = anthropic.Anthropic(auth_token=customer_access_token)
```